**Q: Once I've fetched a Zoom Server-to-Server OAuth token for my WebSocket app, it stays good until I revoke it, right?**

No. The WebSocket connection guide in the Zoom plugin from Anthropic's knowledge-work-plugins repository says Zoom access tokens expire after 1 hour and tells you to implement a refresh before expiration. The token response from `https://zoom.us/oauth/token` gives you both the token and its lifetime: `access_token` holds the token, and `expires_in` holds the lifetime in seconds, usually 3600. The guide's `getAccessToken` function returns both values from that response:

```javascript
return {
  accessToken: response.data.access_token,
  expiresIn: response.data.expires_in // Usually 3600 seconds (1 hour)
};
```

Keeping `expiresIn` lets the client calculate when the token runs out.